**Memory that climbs with every noisy command**

Nadia's build agent runs test suites that print enormous logs, and its memory use rises with the amount of output until the container struggles. She has been piping output to files as a stopgap. Her project is pinned to a release of the Claude Agent SDK for TypeScript older than 0.2.45, and she also wants to try Claude Sonnet 4.6.

Version 0.2.45 of the SDK covered both needs. It improved memory usage for shell commands that produce large output, so that RSS (resident set size, the memory a process holds in RAM) no longer grew unboundedly with command output size. The same release added support for Claude Sonnet 4.6.

Updating the dependency to 0.2.45 or later gives Nadia the memory improvement and support for that model in one step.